Marta builds a small bookkeeping agent with the TypeScript Agent SDK. She changes a value in the settings file in her home directory, but the agent keeps using the value her team committed to the repository.

Settings precedence explains this. When the SDK loads more than one settings file, most settings follow this order, from highest to lowest:

1. Local settings: `.claude/settings.local.json`
2. Project settings: `.claude/settings.json`
3. User settings: `~/.claude/settings.json`

Marta edited the user file, which ranks last, so the project file wins. If `settingSources` is omitted, `query()` loads all three files, as the Claude Code CLI does. To override the team's value for herself in this project, she puts it in `.claude/settings.local.json`, which ranks above both other files. The order holds for most settings rather than all of them.